`/usage-credits` is the Claude Code command for checking or changing the usage-credits setting. The setting matters for ultrareview (`/code-review ultra`, a research preview cloud code review), which always bills as usage credits outside the free runs. The account or organization must have usage credits turned on before a paid review can launch. When they are off, Claude Code blocks the launch, and a user who can manage billing for the account gets a link to the billing settings.